A retired machinist sees a frog on the small gadget sitting on his daughter's desk. He wonders whether Anthropic invented the creature or whether it has a longer history.

The gadget is the ESP32 desk pet from Anthropic's claude-desktop-buddy repository, and the frog is Bufo, the example character in `characters/bufo`. The README in that folder tells his story. According to it, Bufo started out as a custom emoji set, known as the "bufo pack", which spread through tech-company workspaces in the late 2010s "and never left." The same README says that he has a reaction face for every situation and is, by all accounts, "just trying his best." So the frog existed as workplace emoji before he appeared as a character on the desk pet.